**Q: We have some pretty big datasets, and I'm worried an AI assistant connected over MCP would time out or have to pull everything at once. Does the protocol do anything about that?**

It addresses both worries, according to Anthropic's October 31, 2025 article on the Model Context Protocol (MCP), the open standard that defines how LLMs communicate with external systems. For timeouts, Anthropic says that response streaming prevents them on large data operations. For volume, the protocol supports three features to handle large datasets efficiently: pagination, filtering and partial responses. Together with response streaming, these make up the four mechanisms that Anthropic names for working with large amounts of data over MCP.